**Keeping the outage short when swapping a customer's tokens**

The sooner a customer approves after you unlink, the sooner you can exchange the code and restore billing, so book a slot with one of their Admin or Billing members before touching anything. At that time, unlink if the profile still shows **Linked**, and send the approval using the current user profile and an unchanged scope that contains `offline_access`. Save the new `connection_id` and OAuth tokens over the old ones, and the status is **Linked** once more. That is the relink procedure for refresh-token connections in Linked billing, part of the Claude Platform OAuth beta.